The IP Counsel Plugin (`ip-legal`) is the intellectual property plugin in Anthropic's claude-for-legal GitHub repository. It covers five practice areas: trademark, copyright, patent, trade secret and open source. Within them it drafts and triages cease-and-desist letters and DMCA takedowns, both when the user is sending one and when the user is responding to one. It also runs first-pass trademark clearance and freedom-to-operate triage, reviews IP clauses in agreements, tracks registrations and renewal deadlines, and checks open source license compliance.